# Test plan: multi-turn Claude Haiku 5.5 conversations on the Messages API

These four tests check that an application handles Claude Haiku 5.5 thinking blocks, the `thinking` content blocks that hold the model's reasoning and get sent back in later requests.

**Test 1: nothing earlier changes.** Record two consecutive request bodies from one conversation. A Claude Haiku 5.5 thinking block remains valid only as long as the `system` prompt, the `tools`, and all messages before it stay the same, so the second request may only add to the first. In Python, with each body as a dictionary:

```python
def is_append_only(first, second):
    n = len(first["messages"])
    return (
        first.get("system") == second.get("system")
        and first.get("tools") == second.get("tools")
        and first["messages"] == second["messages"][:n]
    )
```

**Test 2: a deliberate edit.** Change the `system` prompt partway through and resend. This fails the prefix check, which is the API's verification that the content before a thinking block is unchanged. Don't assert a single outcome: a failed prefix check sometimes produces a 400 error and sometimes doesn't. The application has to recognize and cope with either result.

**Test 3: upgrade mid-conversation.** Start on `claude-haiku-4-5`, then route the next turn to `claude-haiku-5-5`. Assert that the router passes along every earlier message. This direction preserves the conversation's reasoning.

**Test 4: fallback mid-conversation.** Start on `claude-haiku-5-5` and fall back to `claude-haiku-4-5`. Again assert that the full history is sent. Expect no error from the thinking blocks: Claude Haiku 4.5 can't read them, and the API drops them from the request.